Before rolling a configuration out to a coding bootcamp's laptops, instructor Kwame wants proof that Claude really can't save files outside each student's project folder.

He has set `permissions.blockWritesOutsideWorkingDirectories` to `true`, which needs Claude Code v2.1.314 or later. A quick check confirms it works. In a session, Kwame asks Claude to use the Write tool to create a file outside the working directories, such as `~/block-test.txt`. That path suits the test only when the home directory is not itself a working directory.

If the block is active, Claude Code refuses the call, and the refusal states that the setting blocks writes outside the working directories. Naming the Write tool in the request matters, because the key governs `Write`, `Edit`, and `NotebookEdit` and places no limit on shell commands.